**Why a Safety Case investigation needs more than one source of text**

The Safety Cases API offers message reads, which are requests to read a flagged message, yet a read doesn't always deliver the text. It can fall short in two ways.

The first is an error. When only some reads return 404, the problem can be temporary, so check the request against the limits on message reads and then retry later. A lasting 404 has several possible causes on every platform: the message has expired, it has stopped being flagged, or it appears in none of your Safety Cases.

The second is a response without content. Here `details.content` is `null`, and `details.model` may be too. This Python function takes the parsed response and returns an explanation:

```python
REASONS = {
    "not_captured": "No copy was stored",
    "stored_copy_unavailable": "Anthropic can't return the stored copy",
}

def explain_missing_text(response):
    details = response["details"]
    if details["content"] is not None:
        return None
    return REASONS.get(details["content_unavailable_reason"]["type"])
```

A response with no content is investigated with your own logs, which is why message IDs are worth logging in your systems.

For a message that remains unreadable, a workspace with a Case bucket has another place to look. The message's Transcript may be in that bucket, and the Safety Case file records its location in `transcripts[].object_key`. Where no Transcript exists, the investigation falls back on your logs again.

The deadline doesn't depend on which route worked. A response to the Safety Case is due within its 7 days.